A wedding-planning assistant cuts its oldest messages once the thread gets long, and its developer has learned that the thinking in the remaining turns now fails the Claude API's prefix check. She hesitates over the remedy. If the thinking goes, will Claude lose the turn where it listed the three shortlisted venues?

It will not. On Claude models with preserved thinking, such as Claude Opus 5.6, a kept turn survives either remedy: Claude reads it without the thinking, so the venue list stays in the conversation.

The thinking has to go because the messages that it followed were summarized or cut by the app's own code. She can remove it from the kept turns herself, or send `"drop_block"`. That choice uses `thinking.block_binding` with the `thinking-binding-controls-2026-08-01` beta in the `anthropic-beta` header, and both must reach the API if a gateway sits in between.